Two weekly reports from the same prompt came out formatted differently, and Hana, who runs the reporting pipeline for a logistics firm, suspects her team's packaged instructions changed between runs. She has been copying revision notes into a spreadsheet by hand.

The Claude Messages API response already records what was loaded. When a container tool such as code execution was used, the `Message` has a non-null `container`, and `container.skills` is an array (or `null`) of the skills loaded in it. Each entry has a `type` of `"anthropic"` or `"custom"`, a `skill_id`, and a `version` string of 1 to 64 characters holding the resolved version. For custom skills, `version` is a skill version ID.

Logging those fields per run lets Hana compare reports directly. In Python, on the parsed JSON response:

```python
container = response["container"]
if container is not None:
    for skill in container["skills"] or []:
        print(skill["type"], skill["skill_id"], skill["version"])
```